**Stopping Claude in a channel and deleting the channel's data**

Ending Claude's replies in a Slack channel and deleting that channel's Claude Tag data takes two steps in order. Someone first runs:

```
/remove @Claude
```

An Owner then chooses **Remove this scope** on the channel's page. Scope removal alone leaves Claude in the channel, where the next tag begins afresh with access inherited from the workspace. That holds when the workspace's own setting is on, and also when the workspace has none and the setting on the **Slack** page is on.